Wen, a backend developer, opens the tracker after lunch and finds a new ticket assigned to him, due Friday. Claude filed it from that morning's partner call. He remembers the call a little differently and wonders whether to just begin.

With tickets that Claude Tag files from a call transcript, a review comes first. Before anyone starts on one, the action items should be read against the transcript. Wen opens the recorder's post in the project channel, where Claude's decisions and action items are in the thread, and compares them with what was said. If an owner or a date is wrong, the thread is the place to correct it. A plain reply is enough, and Claude updates the ticket and the published notes page to match.